Nadia, a consultant wrapping up a long engagement, wants to unlink Claude from Slack completely. She selected **Disconnect** once in Slack and wonders whether that covered everything.

It covered one of two connections, because the Claude app in Slack and the Slack connector are disconnected separately.

* For the Claude app in Slack, **Disconnect** on the app's **Home** tab in Slack disconnects her Claude account. This is the one she used.
* For the Slack connector, the Team and Enterprise feature that lets Claude in claude.ai search Slack, she goes to **Customize > Connectors** in claude.ai, finds **Slack**, and selects **Disconnect**.

Disconnecting removes the account connection and deletes past conversations within 30 days, so it does more than unlink an account.